**Q: If I give QuickDesign a valid Facebook page link, it will always figure out the brand, won't it?**

Not always. When `quickdesign spy add` receives a Facebook page URL, QuickDesign's backend, which the QuickDesign skill calls the BFF, has to convert the slug (the handle at the end of `https://facebook.com/<slug>`) into a numeric page ID. It does that by running a Playwright probe against Ad Library. According to the skill, this probe fails for about 10-20% of slugs. The causes it lists are a page that was renamed, a page that is geo-restricted, and a brand that uses a non-obvious URL handle. Passing the numeric Facebook page ID avoids the probe altogether, and the skill ranks that input as the most reliable.